"Deterministic setup" names a harness requirement for evals of Claude API applications, and it has three parts. Seeds are pinned. Anything whose order matters is sorted. The sampling parameters are the ones intended for production. Pinning and sorting keep unseeded randomness and unordered iteration from adding run-to-run variance that is unrelated to the system under test.